# Questions and answers: discovering MCP Events from a client

These answers describe the MCP Events extension as accepted in SEP-3415 (created 2026-10-05, Final), which applies to protocol revision `2026-07-28` and later. Events lets an agent react to upstream occurrences without a user being present.

**How does a client recognize support?**
Through Extension Negotiation. The `extensions` field of the server's capabilities contains the key `io.modelcontextprotocol/events`, and the value under that key is a settings object.

**The value is `{}`. Is Events still supported?**
Yes. An empty object means event support without list-change notifications, because the only setting, the optional boolean `listChanged`, is `false` by default. It tells the client whether the server sends `notifications/events/list_changed`.

**Can a client probe by simply calling an `events/*` method?**
No. Sending such a request to a server that has not advertised the extension is forbidden (MUST NOT). A server without Events replies with `-32601`, Method not found.

**Does the server ever start an `events/*` request?**
It does not, since all of them are client-initiated. Apart from those requests, `notifications/events/list_changed` is the sole message the extension adds, and a client gets it only after opting in on a `subscriptions/listen` stream. If either side lacks Events, the other leaves its core protocol behavior unchanged.

**How does the client learn the event types?**
It calls `events/list`. The result has `resultType: "complete"` and an `events` array. Each entry carries `name`, `description`, `delivery` (the supported delivery modes), `inputSchema` (for subscription arguments), `payloadSchema` (the JSON Schema for `data` in delivered events) and optionally `_meta`.

**What about long lists?**
A `nextCursor` in the result signals further pages, with the semantics of `tools/list`. The follow-up request uses the optional pagination param:

```jsonc
{ "cursor": "..." }
```